**Q: Can I delete an old Cloud KMS-style encryption key or storage bucket as soon as its replacement is saved? We offer Enterprise Frontier Safeguards to our customers on Claude Models on Google Cloud (Google managed), and I like to clean up unused resources quickly.**

Hold off on that cleanup. With Enterprise Frontier Safeguards (EFS, in beta, which Google Cloud calls Preview), retained prompts and responses are stored in a Cloud Storage bucket in your own project. Saving a new bucket or key doesn't make the previous one unused, because Anthropic still needs it for the data already stored. Keep the old bucket or old key working until it expires. The rule is the same whichever of the two you replaced.